**Walk me through what happens at runtime. My Cloud Function has a service account attached and federation is configured with Anthropic. How does it end up making a Claude API call?**

With Workload Identity Federation there are three steps, and two different tokens are involved.

1. The function asks the Google Cloud metadata server for an identity token, which Google signs for the attached service account.
2. It exchanges that identity token at `POST /v1/oauth/token`, and Anthropic returns a short-lived access token.
3. It calls the Claude API with the returned access token.

The flow is the same on Cloud Run, App Engine, Compute Engine and GKE with Workload Identity. An Anthropic SDK performs the exchange and refresh for you when you supply its identity token option, such as `identity_token_provider` in Python.